Your Claude API organization that holds the user profiles is the one to link when preparing an AWS account for Amazon Bedrock zero data retention (ZDR) for end customers. Choose with care, since you can't unlink an AWS account yourself. The portal may reveal that the account is linked to some other organization. If your user profiles are in that other organization, request access in AWS again and sign in to it. If they aren't, take the problem to your Anthropic account team.